An architect who belongs to two firms uses a building-code lookup assistant with a separate login for each. The developer wants to keep her from attaching one firm's Claude organization to the other firm's product account.

Linked billing, a beta feature of Claude Platform OAuth, connects a customer's Claude organization to a user profile so that Claude API requests can be charged there. The code exchange response doesn't say which organization was linked, so the product helps before approval in three ways:

1. Beside the link button, it shows which account in the product is being linked.
2. It asks her to check the Claude account that the approval page displays.
3. It states who can approve: a person with the Admin or Billing role in the customer's Claude organization.

If the architect holds neither role at the firm, a colleague with one of them has to approve.